Repository administrator Svetlana added Claude's review check to the required checks on her main branch, expecting it to stop any pull request with serious bugs. A pull request with a red-marked finding then merged without trouble.

This follows from how Code Review, Claude's managed review service for GitHub pull requests, finishes its check run. The **Claude Code Review** check run concludes as neutral. After some pushes, where Code Review keeps an earlier review's result instead of starting a new review, it concludes as skipped. GitHub counts both neutral and skipped as passing for a required check, so requiring this check doesn't block a merge over findings. If Svetlana wants open findings to hold up a merge, she can use branch protection that requires conversation resolution, which means each finding's thread has to be resolved before merging.